**What makes Entra trust my Kubernetes service account token? Does it cover the whole AKS cluster?**

A federated credential on the user-assigned managed identity creates the trust, and it applies to one specific service account. When you set up Entra Workload Identity on Azure Kubernetes Service (AKS) to reach the Claude API, the credential names the cluster's OpenID Connect (OIDC) issuer URL and a subject of the form `system:serviceaccount:<namespace>:<service-account>`:

```bash
az identity federated-credential create \
  --resource-group <RESOURCE_GROUP> \
  --identity-name claude-inference-identity \
  --name claude-inference-aks \
  --issuer "$AKS_OIDC_ISSUER" \
  --subject system:serviceaccount:inference:claude-inference \
  --audience api://AzureADTokenExchange
```

Here `AKS_OIDC_ISSUER` holds the URL that `az aks show` returns for `--query oidcIssuerProfile.issuerUrl`. The example trusts the `claude-inference` service account in the `inference` namespace, so substitute your own names in `--subject`.